# Design note: a bootstrap server for Claude Desktop on 3P

**Context.** An engineering organization is rolling out Claude Desktop on third-party (3P), the standard Claude Desktop app with a managed configuration that enables third-party inference mode. Each engineer has an individual credential, and the platform team expects to adjust settings often.

**Rejected option.** An MDM (mobile device management) profile carries the full configuration and is identical on every device it targets. Each adjustment would mean exporting and pushing an updated profile, and differing values would mean more profiles.

**Decision.** Use a bootstrap server. This delivery model is meant for cases where per-user credentials or frequently changing settings would make per-group profiles unwieldy. It also fits organizations that don't use MDM at all.

**What goes on the device.** A minimal profile holds nothing but the bootstrap keys:

- `bootstrapUrl`
- optionally `bootstrapOidc` or request headers

**What stays on the server.** The settings live on an HTTPS endpoint that the team operates. At sign-in, the endpoint returns the user's configuration, keying its response to whoever signed in.

**Change process.** The team edits the server's response, and devices pick up the new values at their next fetch. No profile push is involved. The third model, the Enterprise Admin Console, also avoids pushes: running apps take a saved change at their next check and, for most settings, ask the user to relaunch.

**Rollout order.** The minimal profile ships before the app. On both the bootstrap and MDM paths, deploying the configuration first means that users land directly in the third-party deployment the first time they open Claude.